**Moving from `code_execution_20250825` to a newer code execution version on the Claude API. Should `name` get the date suffix too?**

No, leave `name` alone. It must be exactly `code_execution` whichever version you use. The version is chosen by `type`, so that is the only value that changes:

```json
{
  "type": "code_execution_20260120",
  "name": "code_execution"
}
```

Neither field is free-form. `type` has to be one of the tool's version strings, and the three current ones are `code_execution_20250825`, `code_execution_20260120`, and `code_execution_20260521`. Every model that supports the tool accepts all three. On Claude Haiku 4.5, though, programmatic tool calling and REPL state persistence aren't available, so the two newer versions behave like `code_execution_20250825` on that model.